**A colleague mentioned a triage note on her Claude Security finding, but mine doesn't have that field or a resolution. Am I missing a setting?**

Your finding is probably still Open. Claude Security, in beta for Enterprise plans, shows the Resolution and the Triage note only when a finding has been resolved. The Resolution records how it was closed: Marked fixed, Fixed by a merged pull request, or Dismissed. A dismissal can be as a false positive, an accepted risk, a duplicate, or for another reason. The Triage note is optional, so a resolved finding may still have none.